**Changing the page size when listing Plugins**

Without any page-size setting, a request for an organization's Plugins asks for 20 items per page. A client can lower that to 1 or raise it to 100, and no further:

```bash
curl 'https://api.anthropic.com/v1/organizations/plugins?limit=100' \
    -H 'anthropic-version: 2026-10-21' \
    -H "Authorization: Bearer $ANTHROPIC_API_KEY"
```

The setting is the `limit` query parameter of List Plugins (`GET /v1/organizations/plugins`), a Claude API endpoint open to Claude Enterprise organizations that do not have HIPAA readiness enabled.